**Q: Our people are enthusiastic and well trained on AI. Can that make up for the fact that we haven't turned much on for them?**

It can't. Claude Academy's tutorial "Building AI-fluent organizations" states that mindsets and skills can't compensate for missing access. In its AI fluency ecosystem, access is what people can use, from the models themselves to the features that are switched on in the organization. Mindsets are what people believe about AI, and skills are their ability to complete complex tasks with it, but neither fills the gap. Access is also the lever an organization controls most directly. One way to start is to check what information your AI tools can reach.